Marcus, an IT administrator at a regional bank's software unit, is tidying up after a reorganization. One place that receives Claude API traces must now cover different workspaces, and another belongs to a retired project and should go away.

Both jobs use the same path in the Claude API's beta Telemetry Destinations endpoints, where a telemetry destination is an OpenTelemetry destination registered for an organization. The HTTP method decides what happens:

```
POST   /v1/organizations/telemetry_destinations/{destination_id}
DELETE /v1/organizations/telemetry_destinations/{destination_id}
```

`POST` updates the destination. It can change the settings, the state, or which workspaces the destination covers, so Marcus uses it for the first job. `DELETE` handles the second: it deletes the destination, and the destination's workspace list is deleted along with it.